**Q: What happens if one of the steps in the clinical-trial-protocol skill errors out partway through?**

The clinical-trial-protocol skill, in Anthropic's anthropics/healthcare GitHub repository, generates clinical trial protocols for devices or drugs through a series of steps. Each step is driven by its own instruction file, called a subskill, and an orchestrator runs them in order. When a step fails or returns an error, the skill tells Claude to display the error message from that subskill and then ask:

```
Retry step? (Yes/No)
```

Answering Yes re-runs the step that failed. Answering No saves the current state and exits the orchestrator, so the work can be resumed later.